Some tickets at a web host's support desk ask how to reset a password; others describe a tangled DNS failure. The developer behind the triage bot wants Claude to think lightly about the first kind and deeply about the second. Her old code, written for an earlier model, did this by handing extended thinking a smaller or larger `budget_tokens` number.

She is now moving the bot to a Claude 4.6 model on the Claude API. On Claude 4.6 and later models, the configuration to adopt is adaptive thinking, which takes the place of extended thinking. The control for how deeply Claude thinks is effort, so her per-ticket logic should choose an effort level instead of a token count.

Keeping the old number also blocks later upgrades, since Claude 4.7 and later models return a 400 error for `budget_tokens`.